Hye-jin runs IT for a logistics firm with a Claude Enterprise organization. She is writing a cleanup job to tidy inconsistent group labels. Some groups were provisioned by the company's identity provider and others were not, and she wonders whether one loop can handle them all.

It cannot. In the Claude API, RBAC Groups provisioned by an identity provider have the source type `"scim"`, and such groups cannot be modified via the API. The Update RBAC Group endpoint, `POST /v1/organizations/rbac_groups/{rbac_group_id}`, changes a group's name, so renaming a `"scim"` group through it is off the table.

Her job should therefore leave the identity-provider groups out of the rename list and send update requests only for the others. A group's origin appears in the `source_type` field; the example update response shows `"source_type": "direct"`. The RBAC Groups API is offered to Claude Enterprise organizations only.